**`setup.skip` on Argo CD MCP tunnel installs**

`setup.skip` is the value to change when running setup again for a Claude Enterprise MCP tunnel deployed with Argo CD. Set it as follows, then start a full sync:

```yaml
setup.skip: false
```

If the tunnel uses your own certificate authority (CA), set `setup.skip` back to `true` afterward. After a failed sync, start the sync as the fix for an Argo CD sync that fails at setup describes.